**Control Plane on the Claude marketplace: from description to running app**

Control Plane is a plugin listed on the Claude marketplace at claude.com/marketplace/plugins/controlplane, under the tagline "Deploy, scale, and debug cloud apps from one platform." Its listing describes Control Plane as a single platform for containerized apps that spans AWS, GCP, Azure, Oracle Cloud, and the user's own hardware.

The listing follows an app through three stages. In the first, the app comes into being by one of two routes. A user can describe the app in words, and Claude writes it, builds it, and deploys it to a live HTTPS URL. A user who already has code in a GitHub or GitLab repository can have Claude build the app from that repository instead.

The second stage fits the app out for use. The plugin can attach a custom domain, let the app autoscale, and add a database. Five databases are named: PostgreSQL, MySQL, MariaDB, MongoDB, and Redis.

Failures belong to the third stage. According to the listing, the plugin diagnoses them from four kinds of evidence, namely logs, events, metrics, and traces. Once the diagnosis is made, three actions are available for a workload: it can be restarted, rolled back, or promoted.

The three verbs of the tagline match these stages. Deploying covers the path to a live HTTPS URL, scaling covers autoscaling, and debugging covers the diagnosis of failures along with the restart, rollback, or promotion that follows.